# Worked example: rolling out in-app Google sign-in for Claude Desktop on 3P

Priya administers Macs and Windows PCs for a company whose staff have Google Workspace accounts. She wants Claude Desktop on 3P to use Google Cloud's Agent Platform (formerly Vertex AI), with each person signing in to Google inside the app. She has already created a Desktop app OAuth client in her own Google Cloud project.

On an evaluation device she opens **Developer > Configure Third-Party Inference…**. In the **Connection** section she picks **Vertex AI** as the **Inference provider**, then fills in the **Vertex AI credentials** card:

| Field | Value |
| - | - |
| Credential kind | **Interactive sign-in** |
| GCP project ID | `your-gcp-project` |
| GCP region | `us-east5` |
| Google OAuth client ID | `1234567890-abc123.apps.googleusercontent.com` |
| Google OAuth client secret | `GOCSPX-xxxxxxxxxxxxxxxxxxxx` |

The credentials file path field is hidden for this kind. She leaves Google OAuth scopes empty for the default and skips the optional Vertex AI base URL. A colleague on a version before Claude Desktop 19.28495.1 sees the same OAuth fields with names that begin with **Vertex OAuth**.

The **Model list** under **Models** needs at least one entry, so she adds the publisher model ID `claude-sonnet-5`.

To verify the setup, Priya clicks **Apply Changes** and then **Save & Restart**; had the changes already been saved, she would click **Relaunch now**. After the relaunch she clicks **Sign in with Google Cloud**, completes the sign-in and sends a message. Claude replies, which confirms the connection.

Finally she uses **Export**, which produces a `.mobileconfig` file for macOS or a `.reg` file for Windows, and deploys the configuration with MDM.